**Connectors in Claude**

Connectors, found in Claude's + menu, let Claude read and act in apps a person already uses, such as email, calendar, drive, chat and CRM. A connector needs to be turned on only once. After that, every conversation can search the app and quote from it. Writing back to the app happens only where the user allows it. A directory lists the connectors that can be browsed.